An application built on Claude Fable 5 may mix routine jobs with work that depends heavily on the model's capability, and these call for different settings. Routine jobs fit `medium` or `low`, the most capability-sensitive workloads fit `xhigh`, and most other tasks belong at `high`. These values are levels of effort, the setting that primarily governs how Claude Fable 5 trades intelligence against latency and cost.